Sealed envelopes, an Interactive Voice Response System (IVRS) or an Interactive Web Response System (IWRS): a randomized trial's protocol has to state which of these it uses. It must also give an allocation ratio like 2:1 or 1:1, any stratification factors (site, disease stage, or age <65 vs ≥65 are examples), and the procedure, such as permuted blocks, stratified randomization or a computer-generated schedule. Claude supplies these details in Section 6.4 following the clinical-trial-protocol skill from Anthropic's anthropics/healthcare repository.